Whether an Anthropic RBAC Role may receive a particular OAuth scope when tokens are minted for a connector is recorded by the scope action `grant`. Access to an individual tool of a connector is recorded differently, with the tool-access action `use` or `always_allow`. The Anthropic Terraform provider (public beta) exposes both through `anthropic_rbac_role_permissions`, where the scope permission is a `connector_scope` grant and the tool permission is a `connector_tool` grant.